**Q: Weird one: the Compliance API shows `rbac_role_permission_added` for a permission the role already had. Bug?**

It's intended. When a request asks to add permissions to an RBAC (role-based access control) custom role, the feed at `GET /v1/compliance/activities` gets one `rbac_role_permission_added` activity for each permission named in the request, even those the role held before. Removal mirrors this: one `rbac_role_permission_removed` per permission requested, including any the role was already missing. The purpose is that a retried request still produces a complete audit record. When you analyze these entries, read each as "this permission was requested" and don't assume every one changed the role.